**`{ self = {} }` in an agent's `multiagent` settings**

`{ self = {} }` is an entry for a `predefined_agents` list in the Anthropic Terraform provider. It lets the agent delegate to copies of itself. Unlike an entry that names an agent, it carries no `id` or `version`, only an empty object. The list sits inside the `multiagent_20261001` object, the dated type name that serves as the single key of the agent's `multiagent` argument:

```hcl
multiagent = { multiagent_20261001 = {
  subagents = { enabled = { predefined_agents = [{ self = {} }] } }
} }
```